Yoodli, which makes AI sales roleplays, chose Claude for conversational quality, and cost was not the deciding factor. CTO Derek Sessions said, "Claude felt the most human and realistic out of the box compared to other models we tested." The company's go-to-market team spent a lot of time testing the roleplays alongside the engineers. Sales leaders who reviewed transcripts and took part in sessions could tell which model produced the most believable interactions. In several cases, customers picked Yoodli specifically because of roleplay quality.